Which of several custom stop strings ended a Claude Messages API response? Suppose the request listed both "END" and "STOP" and your code reacts differently to each. Two response fields give the answer: the stop reason confirms that a custom string was hit, with the value `"stop_sequence"`, and the `stop_sequence` field names the one that matched. The strings themselves are supplied through the `stop_sequences` parameter, as in this Python SDK example:

```python
client = anthropic.Anthropic()
response = client.messages.create(
    model="claude-opus-5-6",
    max_tokens=1024,
    stop_sequences=["END", "STOP"],
    messages=[{"role": "user", "content": "List three colors, then say STOP"}],
)

if response.stop_reason == "stop_sequence" and response.stop_sequence == "STOP":
    print("STOP fired")
```